The fields of a polled `work` item map onto environment variables when you launch a container for one self-hosted Claude Managed Agents session. The nested `work.data.id` identifies the session and becomes `ANTHROPIC_SESSION_ID`, whereas the top-level `work.id` becomes `ANTHROPIC_WORK_ID`. From `work.environment_id` comes `ANTHROPIC_ENVIRONMENT_ID`. The credential in `work.secret` is injected as `ANTHROPIC_WORK_SECRET`, into that session's sandbox alone and without appearing in any log. The orchestrator also forwards its `ANTHROPIC_BASE_URL` to the container.